Two problems come up often in agents that use tools: bulky, metadata-heavy results fill the context window, and chains of dependent calls each cost a trip through the model. Both shrink when Claude writes a program that invokes the tools and works on their output in the code execution environment, so that irrelevant material is removed before it reaches the model. In the Claude API this approach is called Programmatic Tool Calling, abbreviated PTC.